**A long report build and a Claude agent that shouldn't sit idle**

Imagine an agent with a tool that takes minutes to generate a report, alongside other tasks Claude could handle meanwhile. The beta SDK tool runner is the wrong fit here, since it makes Claude wait for the output of each tool before going further. What lets Claude stay busy while the report builds is the Messages API feature called async tools. Because the tool runner doesn't support that feature, the developer writes the request and tool-result loop by hand.